# Runbook entry: a workflow run ended with `timeout_error` after an interrupt

**Scope.** Claude Managed Agents (beta) sessions in which the agent has started a dynamic workflow run, a job of phases carried out by threads.

**Symptom.** An operator sent `user.interrupt`, left the session alone, and later found a `workflow_run.status_ended` event for a run that ended with `timeout_error`. The agent never commented on it.

**Why the run was still open.** A `user.interrupt` that omits `session_thread_id` or names the primary thread halts only the agent's turn. Naming one of the run's own threads has no effect, and a client has no event that ends a run.

**Why it timed out.** Following an interrupt, runs might pause or might carry on, and their events might not reveal which happened. A paused run's lifetime might keep passing, which can end the run with `timeout_error`.

**Why the agent was silent.** The `workflow_run.status_ended` event is still sent for a run that finishes after an interrupt. The agent's turn on the ending notice might never come.

**What to do now.** Read the run's `result` yourself, or send a `user.message` to the agent.

**What to do next time.** If the work is still wanted, send a `user.message` asking the agent to continue its runs, because they might be waiting for exactly that message. Answer any waiting tool calls first, and if the session is `idle` with `budget_reached`, raise or remove the budget before sending.